**Approving Claude's access on the Blackbaud side**

Scopes for access to constituent (donor) data and event data are approved by a Blackbaud marketplace admin as part of linking Claude to Raiser's Edge NXT. That approval is the last of the admin's three setup steps for the Blackbaud connector, and it follows connecting to the Blackbaud environment. The process begins in the Blackbaud Marketplace, at the app named Claude for Blackbaud.